Sessions on a Claude Code self-hosted runner are seeded from a startup snapshot of the host config directory. That snapshot is kept on disk unless you ask for it to be held in memory. From Claude Code v2.1.271, the choice between `disk` and `memory` is made with `--host-config-snapshot` or `SELF_HOSTED_RUNNER_HOST_CONFIG_SNAPSHOT`. This setting belongs to self-hosted environments, the Team and Enterprise public beta that runs Claude Code cloud sessions on your own hosts.

```bash
export SELF_HOSTED_RUNNER_HOST_CONFIG_SNAPSHOT=disk
```